**Will batching lookups in a script help me stay under rate limits?**

*We're close to our limits. My idea: have Claude wrap 30 inventory lookups in a single Python loop so they register as one.*

The loop won't shrink the count. Programmatic tool calling on the Claude API lets Claude run many tool calls within one code execution, but those calls fall under the same rate limits as regular tool calls. Every call that the code makes is counted individually, so your 30 lookups count as 30. What the script does reduce is token consumption and model round trips, since the individual results stay out of Claude's context and only the final code output enters it.